What a person intends and what an AI system is capable of need a bridge between them, and clear communication supplies it. The skill of communicating effectively with AI in this way has its own name in the AI Fluency Framework: Description. It belongs to the 4Ds, the set of four core competencies covered in Claude Academy's course "AI Fluency: Framework and Foundations".